`HandleShareResume` handles `ZoomVideoSDKShareStatus_Resume` in the Zoom plugin's `ScreenShareManager` example for the Zoom Video SDK on Windows. It re-subscribes only when two conditions hold: the share is already tracked, and its `isSubscribed` flag is false. In that case it calls `subscribeWithView` with `ZoomVideoSDKVideoAspect_Original` and sets the flag to true.

```cpp
auto* sub = FindSubscription(action);
if (sub && !sub->isSubscribed) {
    IZoomVideoSDKCanvas* canvas = action->getShareCanvas();
    if (canvas) {
        canvas->subscribeWithView(mainShareWindow_,
            ZoomVideoSDKVideoAspect_Original);
        sub->isSubscribed = true;
    }
}
```